The Oracle AI Data Platform Workbench Engineer Agent, which Oracle makes as a plugin for Claude Code, governs the Oracle AI Data Platform (AIDP) in addition to operating its Spark/Delta lakehouse. Its marketplace listing names four areas under governance: roles, the credential store, Delta Sharing and audit logs. These sit alongside the plugin's SQL, pipeline and cluster work.